A screenshot, chart or diagram produced by an MCP (Model Context Protocol) tool goes back to the client as base64 data with a MIME type, using the content type named `image`. Text-to-speech (TTS) output or a recording is packaged the same way under the content type named `audio`. The `build-mcp-server` skill's tool-design reference, in Anthropic's `mcp-server-dev` plugin, gives the two shapes, which differ only in their `type` value:

```
{ type: "image", data: base64, mimeType }   // screenshots, charts, diagrams
{ type: "audio", data: base64, mimeType }   // TTS output, recordings
```